A regional bank's security team already pulls every activity for its Claude organization into Splunk. A new ticket asks them to track when someone records a statement about a recommended security setting, and an engineer starts sketching a second connector.

That connector may be unnecessary. These statements are attestations in Security posture, and changes to them appear in the Compliance API Activity Feed (`GET /v1/compliance/activities`) with the type `org_security_control_attestation_updated`. An integration that reads the whole feed already receives them, provided the organization has these activities and no `activity_types[]` filter leaves them out.

The engineer should inspect the existing request. With no `activity_types[]` parameter, the activities are part of what it reads. A filter that lists only other types excludes them. Receiving them reliably takes two more checks: the handler must pass through unrecognized values, and the integration must re-read past windows for late activities.